**Worked example: a first setup of the `regulatory-legal` plugin**

A regulatory counsel has just installed `regulatory-legal` from anthropics/claude-for-legal. It is her first legal plugin from that repository, and she is working in a project folder. She runs `/regulatory-legal:cold-start-interview`. The skill's instructions play out as follows.

Because her working directory is inside a project and is not her home directory, Claude is to warn once that the plugin may be project-scoped, which would limit it to reading files in that directory. She can pause to reinstall user-scoped per QUICKSTART.md, or continue and move files into the folder. She continues.

The short preamble says the plugin is for people who track regulatory developments, assess policy gaps and manage compliance obligations. Had that not been her area, it would have pointed her to `/legal-builder-hub:related-skills-surfacer`. It also offers two depths. Quick takes 2 minutes and captures role, practice setting and primary regulatory regime. Full takes 15 minutes and adds the full watchlist, materiality thresholds, feed cadence, policy library index and comment-period sources. She picks full. Choosing quick would have left her this upgrade, available at any time:

```
/regulatory-legal:cold-start-interview --full
```

No file exists at `~/.claude/plugins/config/claude-for-legal/company-profile.md`, so Claude asks the company questions and writes that shared profile from `references/company-profile-template.md`. Other legal plugins can read it later and skip those questions.

The interview covers role and integrations (Part 0) before it turns to regulators, where policies live and what is material. Claude then connects her policy folder, indexes the policies, and writes the watchlist and materiality threshold to the plugin's configuration file.